A sales analyst complains that his CRM tool looks fine in Claude Desktop, marked as connected, yet every request to it fails. The app never asks him to log in again.

His administrator reads `main.log` in the logs directory on his device and finds `mid-session refresh did not rotate`, with an OAuth error code such as `invalid_request` as its `reason`. For a managed MCP server, this means the identity provider refused a token refresh with an error that Claude Desktop treats as temporary. Claude Desktop therefore keeps retrying and doesn't ask the user to sign in again, which explains the connected status alongside failing tool calls.

To resolve it, the administrator looks up the refused request in the identity provider's sign-in log and corrects what that log reports.